**Q: Our charts show our own numbers, but the board always asks how we compare with similar nonprofits. Can Claude help find comparison figures and put them on the charts?**

Yes. Use Research mode in the Claude app to find sector benchmarks, meaning comparison points for your key metrics. Be specific about which ones you need. Claude Academy's example prompt asks for donor retention rates for organizations in a $500K-$1M annual budget range, average gift sizes for similar mission areas, and program satisfaction scores for workforce development nonprofits. The same prompt ends with: "Then add these benchmarks as reference lines on our existing charts." That request places the sector figures on the charts Claude already built, so your results and the benchmarks appear together.